Claude Tag's Federated agent access has four connection types: **Gateway**, **AWS role**, **Google Cloud identity**, and **Authorization server**. Each one is a different way for your systems to accept the signed identity token that Claude presents, and each has its own setup page. What they share is where authorization happens. In all four, the system on your side decides what the agent may do in your systems.